A platform engineer named Tomás has been asked to take the launch-scanning helper that his legal team uses in Claude Code and run it behind the company's own workflow engine. He hopes to finish in one command.

The template he needs is Launch Radar, in Anthropic's anthropics/claude-for-legal repository. It has the same source as the `launch-watcher` Claude Code plugin agent, and it is the Managed Agent cookbook for `POST /v1/agents`. One command will not be enough, though. The README calls the template a "cookbook, not a product" and says that it will not work out of the box. Tomás has four things to do first: point the MCP connectors (the agent's links to outside tools) at the company's tracker, load the counsel's risk calibration, set the scan cadence, and configure where the weekly memo goes.